**What does a Claude Code Stop hook look like that sends replies from a remote self-hosted test runner over HTTP?**

Set `E2E_REPLY_URL` on the runner to an endpoint your test driver controls, and use this script:

```sh
#!/bin/sh
[ -n "${E2E_REPLY_URL:-}" ] || exit 0
sid=$(printf '%s' "${CLAUDE_CODE_REMOTE_SESSION_ID:-}" | sed 's/^cse_/session_/')
[ -n "$sid" ] || exit 0
jq -r '.last_assistant_message // empty' | \
  curl -fsS -X POST --data-binary @- "$E2E_REPLY_URL/$sid" >/dev/null 2>&1
exit 0
```

The `sed` step rewrites the `cse_` prefix to `session_`, matching the ID that the dispatch CLI prints. `jq` pulls Claude's final message from the hook's stdin JSON, and `curl` posts it. With no URL or session ID the hook does nothing, and it always exits 0. Self-hosted environments are in public beta on Team and Enterprise plans.